An agent in Claude Managed Agents may have `web_search` and `web_fetch` enabled and still get back no pages or search results. That happens when its environment runs under `limited` networking with no hosts listed, because the tools then have nowhere they may go. The fix is to name the sites the job reads, keeping in mind that the sandbox gains access to them too. The list that holds those names is `allowed_hosts`.